# Design note: an activity timeline built from Python Agent SDK hooks

**Goal.** A chat application on the Python Agent SDK (`claude-agent-sdk`) shows a timeline of each exchange: what was asked, what went wrong along the way, and what remained when execution stopped. Hooks, the callbacks that the SDK runs at named events, supply most of the entries.

**Opening entry.** The `UserPromptSubmit` event provides a `UserPromptSubmitHookInput`. Its one event-specific piece of content is the string `prompt`, the prompt as submitted. Everything else in it is `hook_event_name` or a base field such as `session_id`, which the timeline uses as its grouping key.

**Failure entries.** `PostToolUseFailure` reports tool executions that failed. The timeline labels an entry "aborted" when the optional boolean `is_interrupt` in `PostToolUseFailureHookInput` is True, which signals that the failure arrived at Claude Code as an abort and not as an error raised by the tool.

**Known gap.** The application's cancel button calls `interrupt()`. A running tool cancelled that way produces no `PostToolUseFailure` event at all, and the interruption message travels in the tool result. The timeline therefore takes cancellation entries from tool results.

**Closing entry.** The `Stop` event's `StopHookInput` can fill three display areas, each hidden when its optional key is missing:

- `last_assistant_message` is a string with the text of the last message from Claude.
- `background_tasks` is a `list[BackgroundTaskSummary]` covering this session's in-flight background work.
- `session_crons` is a `list[SessionCronSummary]` covering the session-scoped scheduled tasks.